**`aud_tenant` after express admin setup**

`aud_tenant` is the tenant ID, the connector's own ID for a customer workspace, that a setup endpoint returns at the end of express admin setup for Enterprise Managed Auth (Claude Team and Enterprise plans). What happens to it depends on who issues the identity assertion, the signed JWT that Claude presents for a user. For Claude-issued assertions, Claude fills in the tenant ID itself. For identity provider-issued assertions, the administrator has to enter it in their identity provider.